The deployment script for a karaoke bar's song-suggestion agent treats a clean save as a green light. It asks for quicker replies, the save goes through, and the script reports success. That evening, some of the agent's turns fail.

In self-hosted Claude Managed Agents, fast mode is requested by setting `speed` (`Speed` in C# and Go) to `"fast"`, and it depends on two separate conditions. The server has to accept fast mode for the model, which is what a successful save demonstrates; otherwise saving fails with `fast speed not supported for model`. The inference provider, which answers the server's model calls, must also serve that model in fast mode. If it doesn't, the agent saves without complaint, but its turns can fail.

Check the provider's documentation for the model, and leave `speed` out unless both conditions hold.